To include a tool call in the `messages` sent to POST `/v1/messages`, the beta Messages endpoint of the Claude API, a request needs a block that identifies the call, names the tool and carries its input. The identifier may contain only letters, digits, underscores and hyphens (`^[a-zA-Z0-9_-]+$`), the tool name must run from 1 to 200 characters, and the input is a map. That block is `BetaToolUseBlockParam`, marked `type: "tool_use"`, and those values go in `id`, `name` and `input`. A request may leave out `caller`, `toolset_name` and `cache_control`.

```json
{"type": "tool_use", "id": "lookup-7", "name": "lookup_order", "input": {"order": "A12"}}
```